**Picking between Claude in Amazon Bedrock and Claude Platform on AWS**

*Both involve AWS, so what's the real dividing line? And where do agents fit if we go with Bedrock?*

The dividing line is who runs the service. Claude in Amazon Bedrock serves the Messages API on the `bedrock-mantle` endpoint, on AWS-managed infrastructure, with AWS-native authentication, billing and security boundaries. Claude Platform on AWS is the Anthropic-operated alternative on AWS, and it uses AWS Marketplace billing.

Choose the first if you want AWS managing the infrastructure, and the second if you want Anthropic operating it. To run agents on Amazon Bedrock, use Claude Managed Agents for Amazon Bedrock.